**Quick check: the OAuth callback URL for a Zoom App lives in the allow list and redirect settings in Marketplace, not under App Credentials, right?**

Yes. The Zoom Apps SDK environment variables reference in the partner-built Zoom plugin, published in Anthropic's knowledge-work-plugins repository, points to Zoom Marketplace -> your Zoom App -> OAuth allow list / redirect settings. The value belongs in `ZOOM_APP_REDIRECT_URI`, the `.env` key that holds the OAuth callback URL, and the reference marks that key as required. App Credentials is where the two other required values are found, `ZOOM_APP_CLIENT_ID` and `ZOOM_APP_CLIENT_SECRET`.